**A site check that appears for one teammate and not another**

Ravi leads a small web team. Two of his developers run Claude Code in auto mode with the Claude in Chrome extension, and one reports meeting the extension's per-site check more often than the other. Ravi wants to know what decides it.

The basic rule is that Claude acts on a site after the user approves that site when Claude Code asks. Auto mode adds a shortcut: when the auto mode classifier itself approves a browser call to a site, the extension can skip its own per-site check for that call.

The shortcut does not apply if the user's permission rules deny any site to Claude in Chrome, even a site unrelated to the current call. Ravi should compare the two developers' permission rules for such a deny. Running `/chrome` also lets each developer manage permissions.